**New to Claude Code. How do I browse my old conversations and peek at one before reopening it?**

Use the session picker, an interactive list of saved conversations. Open it by running `/resume` inside a session, or from your shell with no arguments:

```bash
claude --resume
```

Move through the list with `↑` and `↓`, or with `k` and `j`. Pressing `Space` previews the content of the highlighted session. `Ctrl+V` previews as well, but only on terminals that don't capture that key combination as paste. Once you have found the right conversation, `Enter` resumes it. `Ctrl+R` renames the highlighted session, and `Esc` exits the picker or leaves search mode.